**I heard etoro only used Claude to help with one mobile app. Is that the whole story?**

No, the work went further than one app. According to Anthropic's case study on etoro, the social trading and investing platform did two large product builds in 2026 largely with Claude: it rebuilt its mobile app, and it built a new desktop platform for active traders, called etoro Edge. After that, etoro carried the same way of working into two other areas, its internal agents and its brand. So the case study covers four strands of work in all: the mobile app, the desktop platform, the company's own agents, and the "Know better" rebrand.